**When AI gets something wrong on my test dataset, how do I know if it's my prompt or the AI?**

Check every response against what you already know to be true, write down each gap, then try adding description. Claude Academy's Claude 101 course separates two cases. Sometimes extra description gets the AI to the result you wanted. If so, include that information in your future prompts for the same task. Other times the gap is a legitimate capability limit of the AI, and that finding can change what you decide to delegate. Your running notes become a record of what to include in prompts and what context you still need to add yourself.